**Q: Single-shot summarizer on the Claude API, one request per document. Will message threads speed it up?**

No. A message thread lets calls after a conversation's first send only their new messages, and a one-call task has no later calls to shrink.

Two other cases get no benefit either. If the wait you measure is on a task's first call, the thread can't move it, even when more calls follow. If your code rebuilds the conversation history between calls, a thread can't help, because it suits a history that only grows by appending.

Short prompts are a gray area. Even with many calls over an append-only history, expect the timing result on short prompts to be "can't tell", since there is little to leave out.